A retired bus driver named Owen knows what kind of break he wants: somewhere quiet for him and his wife, close to the sea. He can say that in a sentence, and he would prefer to search the same way.

The Cottages plugin for Claude, an add-on listed in the Claude marketplace for finding UK holiday cottages, is presented as working like this. Its listing says: "Tell us what you're looking for in your own words and let us show you what's available from over 18,000 quality-checked cottages across the UK." The number and the description "quality-checked" are the listing's own claims.

Once Cottages is added to Claude, Owen can type his wish as he would say it aloud. The listing also invites follow-up questions, so he can ask for more information about a cottage or ask to check other options.